The procedure for moving a Linked billing customer to another Claude organization, in the Claude Platform OAuth beta, has three steps:

1. Unlink the customer. Skip this if they already unlinked your app on their Linked platforms page.
2. Send them to approve again, reusing the same user profile and scope, and have the person approve for the other organization.
3. Replace the stored `connection_id`, the ID of the connection, with the new one. Save the new OAuth tokens too if you use them.

The profile then reads **Linked** again, now through the other organization.